**Q: I skimmed the `ZoomS2SAuth` class in the Zoom plugin and it looks like it fetches a fresh token on every API call. Does it?**

No, it caches the token. `ZoomS2SAuth` is the Server-to-Server OAuth token manager that the authentication-flows guide of the partner-built Zoom plugin (Anthropic's knowledge-work-plugins repository) provides in Node.js and Python. It takes the account ID, client ID and client secret, stores the access token, and computes the expiry from `expires_in`. The Node.js check is:

```javascript
// Return cached token if valid (with 60s buffer)
if (this.token && Date.now() < this.tokenExpiry - 60000) {
  return this.token;
}
```

Python does the equivalent in seconds:

```python
if self.token and time.time() < self.token_expiry - 60:
    return self.token
```

The cached token is reused until 60 seconds before expiry. Otherwise the class requests a new one automatically.